# Environment settings to review before enabling Resumable Messages

Resumable Messages (beta, header `resumption-2026-10-08`) lets a long Claude response pause, return a token and finish in a later request. Some of what makes it work lives in deployment configuration and not in request code. The credential, platform and timeout checks below hold whether your application returns the tokens itself or the SDK resumes automatically.

**Where does the access come from?** For the Claude API, one route is an interactive sign-in with the CLI, after which requests take their access token from that sign-in. Other credentials are available too. A deployment on a cloud platform authenticates with that platform's credentials.

**Which platform rules apply?** The beta is offered on the Claude API, Amazon Bedrock, Claude Platform on AWS, Claude Models on Google Cloud and Microsoft Foundry. On Amazon Bedrock it is not available in AWS GovCloud, and through `bedrock-runtime` it works with InvokeModel only, not Converse. Learn your platform's rules before the first call, since several exist to keep you from losing a token or paying more.

**How long will the client wait?** If the HTTP client enforces a ceiling on a whole request, compare it with the server timeout, the time limit at which the API can pause the turn. The ceiling must be at least as long. When a request can't run for 60 minutes in your environment, shorten the server timeout so that the turn pauses sooner.

**How much may one turn spend?** Billing is per served request, and retries are included. A turn that pauses several times is billed several times, so give each turn a budget.